# Where the Writing Effort Goes in an Initiation Report

The initiating-coverage skill, found in the equity-research plugin of Anthropic's anthropics/financial-services repository, distinguishes text that Claude reuses in Task 5 (Report Assembly) from text that it writes new. The Company 101 material on pages 6-17 belongs to the first kind. It is carried over from the Task 1 research nearly word for word, with nothing changed but formatting, and the quality checklist treats this reuse as critical. New effort is directed at the quantitative parts: financial analysis, projections and scenarios.

The word targets reflect that emphasis. Projection Assumptions, at 2,000-3,000 words, and Scenario Analysis, at 1,500-2,000, are the two longest sections and the two whose word counts are marked critical. Financial Analysis follows at 1,200-1,800 words. Management Bios take 1,000-1,400, made up of 300-400 words for each of 3-4 executives. Four sections share a range of 800-1,200 words: Investment Thesis, Company Description, Growth Drivers and Valuation Methodology. Products & Services is set at 700-1,000 and Risk Assessment at 600-900.

The checklist also sets out how the prose should read. Statements lead with numbers instead of generalities, everything is quantified, and examples are specific. The abbreviation "vs." replaces "versus". The tone stays professional, and typos and grammatical errors count as failures. One of the skill's model sentences reads: "EBITDA margin expanded 500bps to 30% vs. 25% in FY2023".

Order is prescribed too. The Investment Summary on Page 1 is drafted in Phase F, once all analysis is finished, and its bullets synthesize the whole report. Phase G comes afterwards, when the table of contents is auto-generated and every page receives a number.